Among the eight tools of the LegalZoom connector for Claude are four whose names begin with "check" or "get". Going by those names, `check-attorney-consultation-entitlements` covers entitlements to attorney consultations, `get_consultation_topics` covers consultation topics, `get_valid_locations` covers valid locations, and `get_attorney_availability` covers the availability of attorneys. The first of the four is hyphenated, and the other three are written with underscores.